The Skill 9 Meta-Framework of the scientific-problem-selection skill in Anthropic's Bio-Research plugin lists two red flags that arise from risk assessment (Skill 2), where each assumption behind an idea is scored for risk from 1 to 5. If risk-5 assumptions are more than 2 years out, the researcher returns to Skill 1 (ideation) to reframe the problem. If more than 3 assumptions score risk 4-5, the researcher returns to Skill 1 to simplify or change the approach.